Skill and command loading in Claude Code became stricter about names in version 2.1.299. A skill or command is no longer offered if its file or folder name contains hidden characters, direction-changing characters, blank-like characters, `<` or `>`. It stays unavailable until it is renamed. A `name:` value that contains such characters is ignored.